A logistics company reaches Claude through Amazon Bedrock, and its backend is written in TypeScript. Tomás, the platform lead, has been asked whether the team can adopt Anthropic's agent offering without leaving Bedrock. His lockfile pins `@anthropic-ai/bedrock-sdk` at 1.1.0.

The product in question is Claude Managed Agents. Anthropic's TypeScript Bedrock SDK added support for Claude Managed Agents on Amazon Bedrock in version 1.2.0, dated 2026-12-01. Tomás is one minor release short, so his first step is to raise `@anthropic-ai/bedrock-sdk` to 1.2.0 or later.

One earlier release could mislead him. Version 0.35.0 (2026-10-14) added `execution_identity` to Managed Agents agents, but the release that announced Managed Agents support on Amazon Bedrock itself was 1.2.0.